A product designer at a small travel startup has started using AI for mockups and copy, and she wants structured training aimed at people who make products. She has a short gap before her next meeting and wonders whether she can make a start.

Claude Academy's course "AI Fluency for builders" fits her. The course uses "builders" to mean product people, designers and makers, so she is squarely in its audience. Its first lesson, "Welcome to AI Fluency for builders", takes 15 minutes and includes a 4-minute introductory video. That video explains what AI Fluency means in practice and previews the 4D Framework (Delegation, Description, Discernment, Diligence), the four competencies that anchor every later lesson. She can open the first lesson, watch the video, and continue to the exercise, in which she writes a reusable context document for AI.